`handle_item()` with empty parentheses is a complete call inside an `ant beta:worker poll --on-work` container. This `EnvironmentWorker` method from the Anthropic SDK services one already-claimed work item for a self-hosted Claude Managed Agents environment. It needs no arguments there because its IDs, key and per-session secret fall back to environment variables such as `ANTHROPIC_WORK_ID` and `ANTHROPIC_WORK_SECRET`. Given a non-session work item, the method ignores it and force-stops it by itself.